A homeowners-association minutes generator keeps its login secrets in browser storage, and its developer is about to do the same for the step where a management company accepts Claude charges. Linked billing (Claude Platform OAuth, beta) wants these values on the server. The PKCE code verifier is a random secret that proves the back end started the approval. Store it and the `state` value on the back end, tied to the browser session and the customer's record. The pushed authorization request to `auth.claude.com` sends a `code_challenge` made from the verifier: its SHA-256 digest, URL-safe base64 encoded, with the `=` padding stripped. In Python:

```python
import base64
import hashlib
import secrets

state = secrets.token_urlsafe(32)
code_verifier = secrets.token_urlsafe(64)
digest = hashlib.sha256(code_verifier.encode()).digest()
code_challenge = base64.urlsafe_b64encode(digest).rstrip(b"=").decode()
```

Send it with `"code_challenge_method": "S256"`. The stored verifier is needed later for the code exchange.